**Q: I want to call the doc-extract script from the anthropics/healthcare repo in a shell pipeline. What's the command, what comes back, and how do I detect a failure?**

Run the doc-extract skill of the Claude for Healthcare plugin with bun, giving it the input file and, optionally, a MIME type:

```bash
bun <this skill dir>/scripts/extract.ts <input-file> [--content-type <mime>]
```

On success it prints JSON to stdout with the fields `text`, `method` and `pages`:

```json
{ "text": "...", "method": "liteparse | pdftotext | rtf-to-text | passthrough", "pages": 12 }
```

The `pages` field is present when the text has page markers. Failures use a separate channel: the script prints `{"error": "..."}` to stderr and exits with code 1. A pipeline can check the exit code and read stderr for the message.